A member of an organization with the HIPAA configuration applied who wants to run Claude Code in the cloud should put two questions to an Owner. The first is whether the unified HIPAA configuration has been applied, since an Owner can enable cloud sessions only once it is. The second is whether cloud sessions have been turned on. The `/web-setup` command for connecting GitHub can't be used under the HIPAA configuration.